A postdoc runs the same paired RNA and chromatin analysis on two projects, one with several sequencing batches and one with none, and wants to know whether genes are picked the same way in both. They are not. The `analyze_multiome` function in the scvi-tools skill's MultiVI reference (bio-research plugin) branches on `batch_key`, the name of the batch column:

```python
if batch_key:
    sc.pp.highly_variable_genes(
        adata_rna, n_top_genes=n_top_genes,
        flavor="seurat_v3", layer="counts", batch_key=batch_key
    )
else:
    sc.pp.normalize_total(adata_rna, target_sum=1e4)
    sc.pp.log1p(adata_rna)
    sc.pp.highly_variable_genes(adata_rna, n_top_genes=n_top_genes)
    adata_rna.X = adata_rna.layers["counts"].copy()
```

With a batch key, highly variable genes (HVGs) are chosen by the `seurat_v3` flavor on the `counts` layer. Without one, the data is normalized to a total of 1e4 and log-transformed before HVG selection, and the counts are then restored to `adata_rna.X` from `layers["counts"]`.